**Decision guide: which issuer and JWKS mode to register for Claude WIF on Kubernetes**

Setting up Workload Identity Federation (WIF) for the Claude API includes registering a federation issuer, the record that tells Anthropic who signs your workload's tokens. Two questions settle its values.

**Who issues the tokens?**

- On AWS EKS, Google Cloud GKE or Azure AKS, the issuer URL is managed by the provider, and each of those providers has its own WIF guide for finding it.
- On a cluster that runs SPIRE, register the SPIRE OIDC Discovery Provider. It replaces the cluster API server as issuer, and the SPIFFE guide for WIF applies.
- On any other distribution or managed provider, use whatever issuer URL the cluster reports.

**Can Anthropic reach the signing keys?**

The keys come as a JWKS (JSON Web Key Set). When the issuer's JWKS endpoint answers on the public internet over HTTPS on port 443, Anthropic can validate signatures from it. Configure a publicly reachable issuer this way:

```json
"jwks": {"type": "discovery"}
```

Many self-managed clusters use an address like `https://kubernetes.default.svc.cluster.local`, which the public internet cannot reach. Those clusters use `inline` mode: you fetch the JWKS inside the cluster and register the keys directly. Anthropic then treats `issuer_url` purely as a value to compare with the token's `iss` claim and makes no attempt to contact it.

Choosing `inline` adds a maintenance duty. Whenever the cluster rotates its service account signing key, you must update the issuer with the new JWKS. Rotation seldom happens, typically only during cluster upgrades, but until the new keys are pushed, token exchanges fail with a signature error.